# Four workloads and the cache lifetime each one needs

Prompt caching on the Claude Messages API stores a prompt prefix so that later requests can resume from it. An entry lives 5 minutes by default. A 1-hour lifetime (TTL) costs extra, is offered on every platform that supports prompt caching, and is requested like this:

```json
"cache_control": {
  "type": "ephemeral",
  "ttl": "1h"
}
```

**A busy help-desk bot.** Its system prompt goes out every few seconds. The 5-minute cache is the right fit, because a prompt sent regularly at intervals under 5 minutes keeps refreshing its entry at no additional charge.

**A tutoring chat.** Students read a long explanation, try an exercise, and often reply 20 minutes later. The gap is longer than 5 minutes and shorter than an hour, which is the range the 1-hour cache serves best. An agentic side-agent that needs more than 5 minutes to finish fits the same pattern.

**A manual-lookup tool where speed matters.** Technicians ask follow-up questions about a long manual at irregular times, sometimes beyond 5 minutes apart, and they expect quick answers. When latency is important and follow-ups can arrive that late, the 1-hour cache is a good choice. The two TTLs behave the same with respect to latency, so the benefit comes from the entry still being available. Long documents generally show improved time-to-first-token.

**A pipeline close to its rate limit.** Cache hits are not deducted against the rate limit, so a team that wants better rate limit utilization has a reason to choose the 1-hour cache.